A startup building a data-analysis notebook uses Claude Platform on AWS. Sessions stretch across dozens of questions, and the founders want the early exploration condensed and the last few queries preserved exactly. One of them suggests a Claude Mythos model.

What they describe is keep-tail compaction, a Messages API beta requiring `compact-2026-09-04`. The app sends the older turns to be summarized, then sends the returned block followed by the recent turns unchanged.

On Claude Platform on AWS, the supported models are Claude Fable 5.2, 5.1 and 5; Claude Opus 5.6, 5.5, 5, 4.8, 4.7 and 4.6; Claude Sonnet 5.6, 5.5, 5 and 4.6; and Claude Haiku 5.5. No Claude Mythos model is listed for keep-tail compaction on that platform, so the founders should pick from the Fable, Opus, Sonnet or Haiku versions named here.